**Before I submit to anthropics/claude-cookbooks, am I expected to have actually run my notebook myself? A colleague told me the PR form asks about that.**

Your colleague is right. The Testing section of the anthropics/claude-cookbooks pull request template asks you to describe how you tested your changes, and it gives you two statements to confirm:

```markdown
- [ ] I have tested this cookbook/change locally
- [ ] All cells execute without errors
```

The first checkbox covers either a cookbook or another kind of change, and it specifies local testing. The second confirms that every cell runs with no errors. Alongside the two boxes, write out how you did the testing, since the section's instruction is "Describe how you tested your changes".